On a film-shoot scheduling agent built with `claude-opus-5-6`, a request to move one crew call time changed three shooting days at once. The developer's code had swapped every match of `Call time: 06:00` in the saved schedule.

In the Claude API memory tool, the `str_replace` command edits a memory file by replacing `old_str`, and the application's handler should make the change only when `old_str` appears verbatim exactly once. If it occurs several times, leave the file alone and report the lines:

```text
No replacement was performed. Multiple occurrences of old_str `{old_str}` in lines: {line_numbers}. Please ensure it is unique
```

If it occurs nowhere, for instance because the file says `6:00`, also change nothing and return:

```text
No replacement was performed, old_str `{old_str}` did not appear verbatim in {path}.
```

Both strings are recommended wording. Put the message in the tool result's `content` and set `is_error` to `true`.